The Remove Slack Channel endpoint for Claude Tag (DELETE `/v1/organizations/claude_tag/slack_channels/{id}`, beta Claude API) retires a channel's identifier right away: it returns 404 as soon as the request returns, so repeating the removal yields 404. Two kinds of channel return 400 on removal, namely a group direct message and a channel that holds configuration this API does not manage.